Diego inherited an automation project whose notes say it was built on the "Claude Code SDK". When he looks for current material, he keeps finding a product with a different name, and he wonders whether the old toolkit was abandoned.

It was renamed. The Claude Code SDK is now the Claude Agent SDK, the toolkit for programmatically building AI agents with Claude Code's capabilities. The move involves breaking changes, so Diego should not assume that his existing code will run unchanged. Anthropic describes those breaking changes in a migration guide at https://docs.claude.com/en/docs/claude-code/sdk/migration-guide, which he should read before updating the project. The TypeScript package under the new name is installed with:

```sh
npm install @anthropic-ai/claude-agent-sdk
```